The sandbox host sits in a server closet, but a support engineer wants to start conversations with the agent from his laptop. In Anthropic's claude-quickstarts docker-memory demo, any terminal or machine with the same `claude-lock.json` can do it. He reads each ID from the lockfile by the file that declares the resource, then creates a session with the store attached and a first message:

```sh
agent=$(jq -r '.resources["./agents/memory-demo.md"].id' claude-lock.json)
environment=$(jq -r '.resources["./environments/self-hosted.yaml"].id' claude-lock.json)
store=$(jq -r '.resources["./memory_stores/user-preferences.yaml"].id' claude-lock.json)
ant beta:sessions create --agent "$agent" --environment-id "$environment" \
  --resource "{type: memory_store, memory_store_id: $store, access: read_write}" \
  --initial-event "{type: user.message, content: [{type: text, text: 'Remember that I indent with tabs, 3 wide.'}]}"
```

`--resource` attaches the memory store with write access, and `--initial-event` carries the `user.message` that opens the session. The poller on the host claims it and starts a container.